# Quarterly housekeeping checklist for a Claude Enterprise organization

Work through these items with the Admin API and your Claude Enterprise (claude.ai) settings pages.

**Invites**
- [ ] Check whether your plan has a finite seat pool. If it does, each `pending` (unaccepted) invite is holding a seat.
- [ ] Withdraw invites that nobody will accept, or let them expire. Either way, the seat is released. Without a seat pool, invites use nothing.

**Groups**
- [ ] List groups and note `id`, `name`, and `role_ids`, then flag those with sensitive roles.
- [ ] Fetch every page of `GET /v1/organizations/rbac_groups/{rbac_group_id}/members` for the flagged groups, and match the emails to your identity provider's roster.
- [ ] Drop outdated members with `DELETE /v1/organizations/rbac_groups/{rbac_group_id}/members/{user_id}`. For `scim` groups, make the removal in the identity provider.

**Admin API keys**
- [ ] Review keys whose creator moved to a lower role this quarter. A downgrade leaves such a key active with its original scopes.
- [ ] Delete keys that have already been replaced. Use https://admin.claude.com/api-keys, or the **Keys** section at https://claude.ai/admin-settings/api-access, which claude.ai shows as **API** under **Organization settings**.

**People who must stay out**
- [ ] Confirm that each lockout ran in full: identity provider sign-out first, Claude sign-out second, and then removal from the organization. If your organization requires single sign-on, disabling the identity provider account can serve as the last step.
- [ ] Revisit any case where the account was disabled and nothing else was done, because sessions that were already open might not have ended.